**`<examples>` guide the text but don't fix its format**

`<examples>` included in a prompt, along with the system prompt, let a developer guide the style and content of what Claude writes before calling a tool in the Messages API. The wording still varies, since Claude might use different phrasings and approaches to explain its actions. Application code should handle this text as it handles any other assistant-generated text, without depending on particular formatting conventions.